Twenty parallel workers make up the integration test suite of a weather-alerting service. Each worker sets up its own Claude Managed Agents (beta) environment, runs a session and tears the environment down. The session calls succeed, but setup and teardown keep getting refused with HTTP `429`.

Environments are the most tightly limited Managed Agents endpoint group. All Environment operations, such as `environments.create`, `environments.retrieve` and `environments.delete`, share 60 requests per minute (RPM) per organization. They also have a cap of 5 concurrent, and no other group lists a concurrency cap. By comparison, Agents, Sessions and Vaults allow 300 RPM for create operations and 600 RPM for other operations.

Twenty workers calling at once can overrun the cap of 5. The suite should pass its Environment calls through a shared queue that keeps at most 5 in flight and stays within 60 in a minute.